`unreadable` and `not_checked` are two `sensitivity_labels.type` answers that can be provoked, so allowing either one leaves a route around a Microsoft Purview label rule. Both appear in file frames that the beta file checks of Claude Enterprise Inference hooks send to an AI security server. `unreadable` means the file can hold a label but none could be read, and a person can cause it, for example by encrypting the file. `not_checked` means the read was skipped or didn't finish, and a file can be built so that the read fails.